The `ANTHROPIC_WORK_ID` variable is not set automatically in operations tooling, which runs outside the worker host of self-hosted Claude Managed Agents (beta). Look up the target work item with List Work Items, authenticating with the environment key because that endpoint rejects the organization API key. Set the variable to the item's ID, then stop the session with the Python SDK:

```python
import os

import anthropic

client = anthropic.Anthropic()

work = client.beta.environments.work.stop(
    os.environ["ANTHROPIC_WORK_ID"],
    environment_id=os.environ["ANTHROPIC_ENVIRONMENT_ID"],
)
print(work.state)
```